A sports analytics hobbyist wants an agent to download public match statistics and run code that charts them. He owns no servers and has no wish to set one up, install packages or isolate the code that gets executed.

The cloud option in Claude Managed Agents (beta) fits him. Its cloud infrastructure provides secure sandboxes that come with preinstalled packages and network access. He selects this by creating an environment, the configuration for where sessions run, with an Anthropic-managed cloud sandbox, and then starting a session that references it along with his agent.

The alternative is self-hosted execution, where sandboxes run on infrastructure you control. That option exists for workloads with compliance or data-residency requirements. The hobbyist has neither, so the cloud sandbox is the simpler match for his charts.